Should a veterinary clinic's software ready its long prompt ahead of time? It calls the Claude API in two places after hours of silence. At opening time, a receptionist types the day's first question into a triage helper and waits. Overnight, a job drafts appointment reminders while nobody is watching.

The technique in question is pre-warming the prompt cache: getting the unchanged opening of the prompt cached before the real request arrives, so that the request can read it and start answering sooner. For latency, pre-warming is worthwhile only where the first request after a quiet spell is visible to a user. The receptionist's question qualifies. The overnight job does not, because no one sees its wait.

Pre-warming is billed, so even for the triage helper the developer lists its cost beside the seconds it saves before turning it on.